**Commits push fine, but the release tag is rejected**

Aiko, a release manager, asks Claude Code in a cloud session to bump the version, push the branch, tag the release and delete an old feature branch on GitHub. The branch push succeeds. The tag push fails, and so does the deletion.

Her session ran on a self-hosted runner started with `--use-anthropic-git-proxy`. That flag turns on the Anthropic git proxy, which sends the session's fetches and pushes through Anthropic. The proxy allows branch pushes only. A push that deletes a branch fails, and so does a push to any other kind of ref, tags being one example.

Aiko can keep using these sessions for branch work and plan tagging and branch deletion outside the proxied session. Self-hosted environments, where such runners operate, are in public beta on Team and Enterprise plans.